Stopping at the first page of a paginated tool list leaves a wrapped Model Context Protocol (MCP) server only partly declared in Claude Managed Agents (beta). All pages belong in the agent's custom tool declarations, and the self-hosted worker must fetch the identical set of pages from the same server. On both sides, the Python code opens a `ClientSession` (here `mcp_session`), initializes it and then asks for tools:

```python
await mcp_session.initialize()
listed = await mcp_session.list_tools()
```